Salesforce said on Anthropic's Claude for Financial Advisors page that connecting Salesforce to Claude "lets the relationships firms have built on our platform travel with the advisor." The company attached a condition to this: it happens within the permissions and controls that the firms already have in place. It described the joint work with Anthropic as giving firms more ways to put trusted client data to work.